The usage field `cache_creation.ephemeral_5m_input_tokens` can show tokens in a Claude API response even when all of the request's `cache_control` markers use a 1-hour TTL (time to live). Those writes come from the breakpoint that the API automatically puts on server tool results, such as web search output, in requests with prompt caching enabled. That breakpoint always has the default 5-minute TTL, independent of the TTL chosen for your own markers.